**Elliptic curve and RSA keys in one key set**

Verifying an ID token from signing in with Claude (Beta Service) means choosing one key from a set that holds two kinds. ES256 signatures correspond to P-256 elliptic curve keys, and RS256 signatures correspond to RSA keys. The token itself points to the right one: its header records which key signed it and with what algorithm, in the `kid` and `alg` values. Every key in the set carries those same two labels, and the set is fetched from the discovery document's `jwks_uri`.